**One resource, three spellings: REST, Python SDK and `ant` CLI names in the Claude Admin API**

Every resource of the Claude Admin API, which administers an Anthropic organization, has a REST path below `/v1/organizations/`. The SDKs (releases from August 26, 2026 on) expose these resources under `client.beta.organization`, and the `ant` CLI under `ant beta:organization`. Four examples show how the names translate.

**A call on the root.** Information about the organization comes from `GET /v1/organizations/me`. No sub-resource is involved, so Python calls `client.beta.organization.retrieve()` directly, and the CLI puts the verb after a space: `ant beta:organization retrieve`.

**An underscore that becomes a hyphen.** API keys are managed at `/v1/organizations/api_keys`. Python keeps the underscore in `client.beta.organization.api_keys`, which has `list` and `update`. The commands are `ant beta:organization:api-keys list` and `ant beta:organization:api-keys update`.

**The same rule with filters.** `GET /v1/organizations/rate_limits` reports the organization's rate limits. In Python it is `client.beta.organization.rate_limits.list(model=..., group_type=...)`, and at the shell it is `ant beta:organization:rate-limits list`. TypeScript uses camelCase for both of these sub-resources: `apiKeys` and `rateLimits`.

**An underscore that becomes nesting.** Federation issuers, part of workload identity federation, break the pattern. The REST path is flat, `/v1/organizations/federation_issuers`, but Python splits it into `client.beta.organization.federation.issuers` and the CLI joins the parts with a colon: `ant beta:organization:federation:issuers create|list|archive`. The SDK has the same three methods, `create`, `list` and `archive`. Whichever spelling is used, issuer requests are OAuth-only: they need an `org:admin` bearer token, and an API key is rejected.